`self_hosted` is the environment type in Claude Managed Agents (beta) under which a session accepts just one kind of resource. That kind is `memory_store`, and it has to be attached when the session is created. The other two resource types, `file` and `github_repository`, are rejected in a self-hosted environment. As a result, AddResource (`POST /v1/sessions/{session_id}/resources`), which attaches those two types, has nothing it can attach to such a session.